**What do I need to remember when I kick off a background summary?**

*New to this. I want Claude to summarize my chat history while the chat goes on. Do I just send the request and keep the response for later?*

Almost, but save one number too. With background compaction (beta on the Claude API), you send the compaction request with your history exactly as it is at that moment, and you note how many messages went into it. In Python, with the messages in a list named `history`:

```python
sent = len(history)
```

The count matters because new turns pile up between sending the request and using its result. When the summary block arrives, the number tells you which messages to replace, so the newer turns stay where they are.